**`ai-brand-citation-visibility`**

`ai-brand-citation-visibility` is one of 12 independent skills in the AI Search & SERP plugin from Automations.app, listed on the Claude marketplace. It measures distinct brand mentions and citations. The measurement is made within a declared AI-answer observation set, that is, a stated collection of observed AI answers. The skill is transparent about denominators (the totals that counts are measured against), aliases, deduplication and missing data.